An API routine in Claude Code is an automation triggered by API calls. Every routine gets its own endpoint and auth token, and a POST request carrying a message returns a session URL. Anthropic's April 14, 2026 announcement suggests wiring Claude Code into alerting, deploy hooks, internal tools, or anywhere an HTTP request can be made. Its example prompt is: "Read the alert payload, find the owning service, and post a triage summary to #oncall with a proposed first step."